A clerk for a California county has a finished order form for an AI service on her desk and doesn't know where to send it. A counterpart at a state agency told her to upload it to a portal, but that advice fits a different kind of buyer.

The form is Std. Form 20A (Statewide Telecommunications/IT Order Request), used to buy Anthropic's Claude through California's Statewide IT Shared Services (SITeS) program. Every completed Form 20A goes to the California Department of Technology (CDT), which administers the contract, and the channel depends on who is ordering. State entities submit through the OSTP Intake portal. Local agencies email the completed form to CDTStatewides@state.ca.gov. Since a county is a local government, the clerk sends hers by email, while her state counterpart uses the portal.